**Managed Agents Memory and file input in `ant` 1.3.0**

*Question:* Two things I'm trying to date for our team notes. When did the `ant` CLI pick up memory for Managed Agents, and when did it start passing along a file's name and type when I feed it a file?

*Answer:* Both arrived in one release. Anthropic's `ant` CLI (anthropics/anthropic-cli) version 1.3.0, dated 2026-04-23, added API support for Managed Agents Memory, listed under the abbreviation CMA, which was a public beta at that point. In that release the CLI also began sending the filename and the content type when it reads input from files. For your notes, write down 1.3.0 and April 23, 2026 for both items, and mark Memory as beta at the time.